Tomasz has inherited the admin duties for his marketing agency's chat agent from someone who left. The settings use terms he hasn't met, and he wants one place to look them up along with advice on good practice.

The `config-guide` skill is that reference. It ships in claude-tag-troubleshoot, a Claude Code plugin in Anthropic's anthropics/claude-tag-plugins repository that helps users set up and debug @Claude, the agent that responds when tagged `@Claude` in a connected chat surface.

`config-guide` covers eight topics: agents, agent scopes, identity profiles, presets, connections, rules, GitHub repos and custom instructions. It also includes the inheritance table and best practices. The table matters because @Claude settings inherit from organization → workspace → channel.

If Tomasz later finds that a plugin or skill he configured isn't loading, the plugin's other skill, `debug-plugins`, is the diagnostic for that problem.